A tooling engineer had a trick: his callback rewrote a tool's arguments just before it ran and slipped in an extra `traceTag` key of his own invention. One upgrade later, the extra key stopped arriving.

His callback is a PreToolUse hook in the TypeScript Claude Agent SDK, and it returns the rewritten arguments as `updatedInput`. Version 0.3.300 changed how that value was treated when it came from PreToolUse and PermissionRequest hook callbacks. It began to be validated like Claude's own input, and unknown keys were dropped. His tag was an unknown key, so it was removed.

He should return only keys the tool accepts, with values that pass the same validation as Claude's input, and keep his tracing data elsewhere in his application. The `canUseTool` callback was unchanged by that release; only those two hook types were affected.